Tax-loss harvesting candidates in a TRES Finance cost basis export are identified as the lots carrying the largest unrealized losses. The same review covers lot age (whether any are very old), impairment amounts where they apply, and totals for cost basis and unrealized gains. It is applied to Cost Basis Roll Forward, Cost Basis Inventory and Cost Basis Stack reports by tres-report-analyzer, a skill in the TRES Finance plugin for Claude Code.